Second-opinion calls in a plugin-building agent for online storefronts went up the week its developer added this line to the user message:

```text
(Advisor: please keep your guidance under 80 words. I need a focused starting point, not a comprehensive plan.)
```

The developer considers reverting it. The agent uses the Claude API advisor tool (`advisor_20260301`, beta), where an executor model consults a stronger advisor model mid-task. Anthropic's testing showed the same pattern: the line raised how often the executor consulted the advisor, yet total cost still fell, because there were more consults and each was shorter. Compare total cost, not call count.

For the strongest cost-versus-quality tradeoff, combine the line with the timing guidance in Anthropic's suggested system prompt for coding tasks. If a Claude Haiku 4.5 executor on mostly coding work already uses the alternative Haiku block, pair the line with that block instead.